**Q: Beginner question, sorry! Claude API webhooks apparently have something for a user profile's program status changing. What is it called, and which fields can I read?**

The object is `BetaWebhookUserProfileProgramStatusUpdatedEventData`, part of the Claude API's beta webhooks, and you recognize it by `type: "user_profile.program_status_updated"`. Three more string fields come with it: `user_profile_id`, `organization_id` and `id`.

```json
{
  "type": "user_profile.program_status_updated",
  "organization_id": "...",
  "user_profile_id": "...",
  "id": "..."
}
```

`user_profile_id` is the ID of the user profile that triggered the event, and it is the field to rely on because `id` is deprecated. Unlike vault or memory store event data, this type has no `workspace_id`.